A scheduled deployment in Claude Managed Agents replays the same `initial_events`, the events carrying the kickoff, on every run. The launch-your-agent skill (anthropics/launch-your-agent) therefore requires anything reused on a schedule, including the kickoff text and the system prompt, to use relative dates. Its examples are "today" and "the last N days as of this run". A literal date is never used in that text.